**Counting passes without listing every reason**

Six different reasons lead to a pass in Claude Compliance API Security posture results, two to a failure, two to an unattested result and three to a descriptive one, 13 in all. New values can be added, so a count that enumerates reasons can miss controls. Each reason has a single result, which lets this Python line count on the result alone:

```python
passed = sum(1 for c in posture["controls"] if c["rating"] == "passed")
```

Here `posture` is the parsed JSON response. An unknown result value falls outside the pass count, as it should. The reason field is `status`, and the result field is `rating`.